List RBAC Group Members is a beta endpoint among the Claude API's organization endpoints. It lists the members of an RBAC Group, and it is called with the `GET` method on this path:

```
GET /v1/organizations/rbac_groups/{rbac_group_id}/members
```

The placeholder `{rbac_group_id}` stands for the ID of the RBAC Group whose members are to be listed, and it is the only variable segment in the path.